**Leftover locks and partly written files**

A stale lock or a half-written file in a cloud environment can be the trace of a shell command that was stopped with no chance to clean up. That happens in two cases: the agent ended the script, or the server ended it because the thread's open scripts passed their memory limit. Either way, the command in progress is terminated along with any background processes it launched. The behavior applies to scripts in Claude Managed Agents sessions with async tools, a beta feature.